**Which metrics does Anthropic's sample evaluation for ticket routing measure, and is that list fixed?**

It measures two: accuracy and cost per classification. Accuracy comes from checking whether the intent label Claude assigns to each test ticket matches the known label. Cost per classification is worked out from the input and output tokens that each Claude API call used, which the Python example reads from `message.usage`.

The list is an example and not a limit. Your team might need to assess Claude on other axes, depending on which factors matter in your support operation. Each metric also needs a threshold; sample ones are 95 percent accuracy out of 100 tests and a 50 percent average cost reduction from the current routing method.